"3Q FY24," "Q3 FY2024" and "Third Quarter Fiscal 2024" are all ways of labeling a third quarter, just as "1Q24," "First Quarter 2024," "Q1 FY24" and "Q1 2024" label a first. Release titles vary too, for instance "[Company] Announces Third Quarter Fiscal 2024 Financial Results." Claude is told to recognize these forms under "Handle Naming Variations," a step in the workflow of the earnings-analysis skill in anthropics/financial-services.